`the CA that you supply is not usable` is a setup failure for MCP tunnels in Claude Enterprise that concerns your own certificate authority (CA). The rest of the message names the requirement that you have to meet. Meeting it sometimes takes a new CA. In that case, if no install uses the CA that setup refused, have an Owner (Owner or Primary Owner) revoke the refused CA before you add the new one, because a tunnel holds two CAs at most. On Helm, with the install name `mcp-tunnel`, this command reads the setup log:

```bash
kubectl -n mcp-tunnel logs job/mcp-tunnel-setup
```